**Q: My understanding was that zero data retention means literally nothing from a request sticks around. Does that hold for Claude's structured outputs?**

Not entirely, and the feature's zero data retention (ZDR) eligibility is "qualified." Structured outputs make Claude's response follow a JSON schema that you send with the request. Your prompts are not stored, and neither are Claude's outputs. The one item that is kept is the JSON schema, which is cached for up to 24 hours since its last use. Because the window counts from the most recent use, it isn't a fixed 24 hours from the first time you sent the schema. One more condition belongs to the qualified status: restrictions apply to Covered Models.